An admin can walk away after pairing a Slack workspace with a Claude organization without losing the pairing, but selections on the final launch step are different. They are saved only at the moment the admin clicks **Launch Claude Tag**, so leaving before that click means they weren't kept. To pick up Claude Tag setup later on a Team or Enterprise plan, the admin clicks **Resume setup**, which carries on from the step after pairing.